**Q: What should my HTTP MCP server send back when a request shows up with no valid token?**

A: A Model Context Protocol (MCP) server that uses authorization responds with `401 Unauthorized` and a `WWW-Authenticate` header:

```http
HTTP/1.1 401 Unauthorized
WWW-Authenticate: Bearer resource_metadata="https://your-server.com/.well-known/oauth-protected-resource/mcp",
                         scope="mcp:tools"
```

The `resource_metadata` value points to the Protected Resource Metadata (PRM) document defined in RFC 9728, which tells the client which authorization servers your server trusts. The header can carry this pointer; if it doesn't, the server must serve the PRM document at a well-known URI. The header should also name the scopes needed to access the resource, as `scope="mcp:tools"` does here.